**Turning on the context editing beta from Python**

A request that should run with the Claude API's context editing beta is sent in the Python SDK with `client.beta.messages.create`, the message call in the SDK's beta namespace. Along with the model, token limit and messages, the call lists the feature's exact name under `betas`. For context editing, that name is `context-management-2025-06-27`.

```python
client = Anthropic()

response = client.beta.messages.create(
    model="claude-opus-5-6",
    max_tokens=1024,
    betas=["context-management-2025-06-27"],
    messages=[{"role": "user", "content": "Hello, Claude"}],
)
```